**`WorktreeRemove` hook event in Claude Code**

`WorktreeRemove` is a Claude Code hook event, meaning a lifecycle point at which Claude Code automatically runs a handler you define. It runs when Claude Code cleans up a worktree (an isolated working copy) that your `WorktreeCreate` hook created. The two events work as a pair: whenever you configure `WorktreeCreate`, add `WorktreeRemove` so that you control how cleanup happens. Ordinary git-based worktrees need neither hook, because Claude Code removes them automatically with `git worktree remove`.